**How long should I hold off for an open run?**

*I want to tune my Claude Managed Agents agent and need its dynamic workflow, but one run hasn't ended. It might be paused, honestly I can't tell.*

Don't wait in your case. The general rule in Claude Managed Agents (beta) is that an open workflow run has to end before you can ask the agent for the workflow, so you normally wait for `workflow_run.status_ended`. Three exceptions make waiting a poor choice: the run is paused, its state is unclear, or it could run for hours. An unclear state is what you describe. Make the change using the run's events and threads, and state that it is an inference from them and not from the workflow.